**Forms that AI hallucinations take**

Hallucinations, the errors in which an AI model such as Claude makes things up, show up in many ways. Three forms that Anthropic names are citing a research paper that doesn't exist, making up fake statistics, and getting facts wrong about real people or real events. In one example from Anthropic, Claude was asked about papers written by Jared Kaplan and confidently gave titles, none of which existed. Anthropic noted that it took a while to find an example like that.